**Five misreadings of Claude API prompt-cache evidence**

**"The `cache_control` marker moved, so that broke the cache."** In a multi-turn conversation the marker shifts to the newest turn on each request, so any two neighbouring payloads disagree about its position. Blocks that were marked before remain cache hits. Delete the markers from logged request bodies before comparing them.

**"`diagnostics: null` confirms a hit."** Cache diagnostics, the opt-in server-side comparison of consecutive requests offered on some platforms, returns `diagnostics: null` when it found no divergence before the last breakpoint. Matching prefixes and a cache read are separate claims, and only `cache_read_input_tokens` shows the read.

**"`{"cache_miss_reason": null}` means there was no miss."** That value says the comparison had not finished in time. The next turn is the place to look.

**"`previous_message_not_found` shows my prompt changed."** Neither this value nor `unavailable` describes the prompt, because no comparison took place. The former usually traces to a predecessor request that was sent without a `diagnostics` object, was made in another workspace, or has aged out.

**"A write I never marked must be a bug."** Server tools, web search among them, insert their own 5-minute cache write following tool results whenever the request is already using caching. Such a write is normal and invalidates nothing. To see which lifetime the written tokens carry, open `usage.cache_creation`, which divides `cache_creation_input_tokens` between `ephemeral_5m_input_tokens` and `ephemeral_1h_input_tokens`.